`hideVimModeIndicator` is an optional field of the Claude Code `statusLine` setting. It suppresses the built-in `-- INSERT --` text that appears below the prompt. Set it to `true` when your status line script renders the `vim.mode` field of the session data itself, so that the mode isn't displayed twice.

```json
{
  "statusLine": {
    "type": "command",
    "command": "~/.claude/statusline.sh",
    "hideVimModeIndicator": true
  }
}
```